**208,838 tokens for five tickets**

Five support tickets consumed 208,838 tokens when a customer service agent kept its full conversation history from start to finish. Of that sum, 204,416 were cumulative input tokens and 4,422 were output tokens, spread over 37 turns. The model was `claude-sonnet-4-6`, driven by `client.beta.messages.tool_runner`, the beta tool-use loop in the Anthropic Python SDK, with no `compaction_control` setting to summarize the history. These numbers are the baseline results recorded in the Claude Cookbook tutorial "Automatic context compaction", published November 24, 2025.